**Q: Tool-side audit for an agent going to Claude Sonnet 5.6. What applies no matter which model it runs today?**

For an agent built on the Messages API, these four tool steps apply to every starting model:

1. **Computer use:** Move to the computer use toolset if you use an earlier version of the tool.
2. **MCP servers:** Rename any MCP server that the API rejects.
3. **Removing tools:** Use `tool_removal` blocks if you take tools away mid-conversation.
4. **Clearing results:** Test agents that clear tool results.

Each step matters only if your agent uses the feature, so an agent with a fixed tool list has nothing to do for the third. Agents on Claude Managed Agents follow a separate set of steps for moving an agent to a new model.